**`get_record` runs once in the follow-up turn**

`get_record` is the one tool in Anthropic's inventory example for the Claude API; it returns a product or supplier record by ID. In the illustrated output for `claude-opus-5-6`, the first turn calls it for MUG-7 and for supplier SUP-2. The second turn calls it for MUG-9 alone. Claude still cites SUP-2's 200-unit minimum order, because the first turn's result, "lead time: 4 weeks, minimum order: 200 units", remains in the `messages` history that accompanies each request. The records in the example are made up.